Amazon Bedrock, Amazon Bedrock (bedrock-runtime) and Claude Platform on AWS are three separate entries with the same status: stable. Claude Models on Google Cloud adds two more, Anthropic managed and Google managed. Microsoft Foundry and the Claude API bring the count to seven, and all are stable. The feature that they support is the Messages API tool loop with thinking, in which Claude thinks, calls a tool, and answers on a second request that carries the result.